Suda Kovacs inherited her nonprofit's Slack administration along with a hand-kept spreadsheet of which channels get extra access because of their names. She suspects it is out of date.

Claude Tag already shows this. Every channel rule, which attaches bundles of access to channels matching a name pattern, has a row on the **Channels** tab under **Claude's access** at `claude.ai/admin-settings/claude-tag`. Selecting the row opens the rule's page.

There Suda sees the rule's bundles and a **Matching channels** section, which lists the channels on the **Channels** tab whose names fit the pattern. An Owner also gets **Add bundle** on that page. If a rule is obsolete, an Owner opens the page's **⋮** menu and chooses **Delete rule**, which also removes any environment the rule had set.